The Org default label appears in the Default row of Claude Code's `/model` picker, next to the name of the default model that a Claude Enterprise admin chose (v2.1.196 or later). The label is the same for an organization-wide default and for a role default. A role default covers members of that custom role and outranks the organization-wide one. If several of a member's roles set different defaults, the most capable model applies.